**`error_code` routing for a failed thread continue request**

`error_code` decides where to look when a continue request on a Claude API message thread fails with Resumable Messages (beta) enabled. A code beginning with `thread_` is handled with the thread error table. A `resumption_` code belongs to Resumable Messages troubleshooting, and so do 429 and 5xx errors. One addition applies to `thread_` handling: a newer response that you receive counts as the next response of the turn, and if it paused, its token is the one to use from then on.